The default on-demand compaction prompt on Claude Opus 5.6 and Claude Sonnet 5.6 (beta `compact-2026-09-04`) addresses protected values. It tells Claude to leave out values that your system prompt or system messages say not to reveal, to keep the rule that protects each value, and it lets the summary include what the user shared. A custom `instructions` string replaces that prompt entirely, so give the same directions in yours. Confidential values can still end up in a summary, so don't show it to end users.